A legacy app left listening on a local port, a watcher still active, or a subagent that has not yet returned should not outlast a module rewrite in Anthropic's Code Modernization plugin. Claude's instructions are to keep helper agents in the foreground, collect each result before its turn ends, shut down whatever servers or processes it started, and report the shutdown to the user. These requirements are part of the `modernize-transform` command, which rewrites one legacy module in a target stack.